**Why a prefix check cannot identify a Slack Enterprise Grid**

Code that sorts Slack identifiers by their first character, labeling everything with an `E` as an Enterprise Grid, will mislabel some workspaces. Grid identifiers look like `E0123ABCD`, but certain older workspaces were given identifiers with that same initial letter. This matters when processing the Compliance API's List remote sessions endpoint (`GET /v1/compliance/apps/sessions/remote`), where a Claude Tag session's Slack conversation carries a workspace or Grid identifier in `slack.workspace_id`. A leading `E` in that field is not proof of a Grid.